The feedback step of building a personal benchmark comes right after Claude drafts the five items. In the Claude Academy course "AI Fluency for Scientists" (beta), you imagine that someone you work with proposed them and ask three questions. Which items don't matter? Which are too easy? Where is "what good looks like," the description of a passing answer, wrong? You tell Claude your answers and see what it changes.